**Q: I prep calls for the same accounts every week in Claude Cowork and I'm tired of setting up the context again each time. Any way to make it stick?**

Create a project from your working folder, the folder on your machine where you keep the account's deal files, such as the mutual action plan, your notes and the proposal. With a project built from that folder, your account context, instructions and memory stay attached, so they carry over from one prep session to the next. This is worth doing if you prep calls regularly. Otherwise you can simply point Claude Cowork at the folder in the chat bar and run your prompt.